Lucía maintains a nightly reporting job for a retailer. Her Anthropic organization has one service account set aside for that job, and she wants her federation rule tied to that exact account and no other.

The Claude API's federation rules have an object for this, `ServiceAccountTarget`. Its purpose is to "Bind to a fixed service account by ID." The account is fixed and is identified by its ID, so Lucía needs the ID of the reporting job's service account when she sets the rule up.

This object is separate from `FederationRuleMatch`, which handles the question of whether an incoming JWT qualifies. Lucía creates the rule with `POST /v1/organizations/federation_rules`, using an OAuth access token with the `org:admin` scope, because that endpoint does not accept Admin API keys.